**Quickest kill switch for a live Managed Agents session on Claude Models on Google Cloud (Anthropic managed): pull `roles/claude.user` from whoever started it?**

Pulling the role won't stop it. On this platform, access is checked when a session is created and not while it runs, so the session continues after the identity loses access.

Use an interrupt instead:

1. Send the session a `user.interrupt` event by itself, with no other events alongside it.
2. Wait until the session is `idle`.
3. Archive or delete it, if you want it gone.

Revoking access and stopping sessions are separate jobs here, so an offboarding or incident procedure needs a step for each.